**Why a fresh Cloud Run deployment of Claude apps gateway can't be signed in to yet**

Right after deploying Claude apps gateway to Cloud Run, check the service's logs to see that the container started, and hold off on testing sign-in. Signing in needs a privately resolvable hostname, which you provide through either an internal Application Load Balancer or internal-only ingress combined with private DNS, as Cloud Run creates neither one for you. The obstacle is that the default `*.run.app` address is public, and public addresses fail the `/login` private-network check.